**Q: My agent keeps hitting a host that srt blocks and has no idea what to try instead. Is there a way to explain the block to the model?**

Use `network.deniedDomainReasons`. This optional map in Anthropic Sandbox Runtime (srt) goes from a `deniedDomains` entry, matched by exact string, to a model-facing reason. When that entry denies a connection, the reason appears in the `<sandbox_violations>` line. Entries without a reason report a generic one.

A reason should say what is blocked and name the sanctioned alternative, as in this value for the map:

```json
{"github.com:22": "SSH pushes to GitHub are blocked; use an https:// remote"}
```

Because matching is by exact string, the key must be spelled just as the entry is in `deniedDomains`.